In a pull request for a freight-quoting tool, the author registers each forwarding company with the Claude API and passes the company's account number as `reference_id="acct-8841"`, right beside the name. The reviewer flags that line.

The call creates a user profile, the record that lets Claude API requests be attributed to one end customer. In the Python SDK's `client.user_profiles.create`, `name` and `access_type` are top-level arguments, but `reference_id` is nested: it is a key of the `external_user_details` object.

```python
profile = client.user_profiles.create(
    name="Northline Forwarding",
    external_user_details={"reference_id": "acct-8841"},
)
```

Here `access_type` is left out, because forwarders use the product and the default, `application`, fits them. A customer buying API access would get `access_type="passthrough"` at the same level as `name`. Requests are then tagged with the returned `profile.id`, which the tool stores on the customer record.